The `oncall-setup` skill in Anthropic's oncall-kit GitHub repository is a markdown instruction file that walks Claude through setting up a Claude-assisted on-call in five gated phases, numbered 0 to 4. Its last two phases have distinct goals. Phase 3, Validate, aims to "prove the drafted playbooks against incidents they weren't built from," where the playbooks are the triage drafts mined from the team's incident history. Phase 4, Install, aims to "turn it on, narrowest first." The oncall-kit repository is a reference implementation that is not maintained and does not accept contributions.